Imagine a Skill author who wants a bundled script to call a web service and add a missing library on the fly. Through the Claude API, neither step works, because the environment that hosts Agent Skills is sandboxed, cut off from the network and closed to runtime package installation. That environment is the container of the code execution tool, which is also why the tool is a prerequisite: without it, Skills on the API have nowhere to run.